`POST /v1/organizations/plugins` uploads a new plugin to a Claude Enterprise organization through the Plugins API, and `POST /v1/organizations/plugins/{plugin_id}/versions` uploads a new version of an existing one. If the organization uses a customer-managed encryption key, both calls depend on it, since a version's files are encrypted with that key. During a period when the key is unavailable, either upload is rejected with `400` and the code `cmek_key_disabled` or `cmek_key_network_blocked`. A `503` response is also possible in that period.